Policy-monitor, a skill in the ai-governance-legal plugin of anthropics/claude-for-legal, has Claude flag four things when it reads AI Impact Assessments (AIAs) during a sweep for AI policy drift. These are use cases missing from the use case registry, use cases approved with conditions that the AI policy doesn't reflect, an added vendor that the policy doesn't cover, and an automated decision deployed where the policy implies human oversight.